Lower token use and better caching were the purpose of three changes shipped on March 27, 2026 in Claude Code 2.1.86. Compact line numbers and deduplication of unchanged re-reads came to the Read tool. Dropping JSON escaping from raw string content trimmed the overhead of `@` file mentions. Taking dynamic content out of tool descriptions raised the prompt cache hit rate, a gain reported for Bedrock, Vertex and Foundry users.